**Troubleshooting all candidates instead of one error**

On one Claude API endpoint, a linked billing refusal narrows the problem to a group of errors only. A `402` may be either of two errors, and the `403` errors resemble one another as well, so each matching error has to be worked through. All you can match on is the HTTP status and `error.code`, which gives an error type like `billing_error`, while `error.type` reads `invalid_request_error`. The endpoint that omits the specific codes in this Claude Platform OAuth beta is `/v1/chat/completions`.